**Q: Claude won't answer in a Slack channel where we have a contractor on a guest account. Did we break something?**

No, that's the default: Claude Tag is disabled in any channel that includes a Slack guest. The setting that changes this is **How should Claude work in channels with guests**, and it's set per scope.

Under **Claude's access > Channels**, open the **Slack** page, a workspace's page or a single channel's page, go to the **Advanced** tab, and find it in the **Access** group. Its values are **Restrict** (the default), **Channel only** and **Full access**. The same setting decides whether Claude answers in Slack Connect channels, which are channels shared with another company.